**Rori and Tari compared**

Rising Academies, an education organization active across Sub-Saharan Africa, used Claude on the Claude Platform to build two mobile tools that complement existing educational systems. Anthropic's customer case study describes how they differ.

| | Rori | Tari |
|---|---|---|
| User | Students | Teachers |
| Role | Virtual math tutor | Teacher support system |
| Channel | WhatsApp | WhatsApp |

**Claude's part in Rori.** If a student asks an off-topic question, Claude uses retrieval augmented generation (RAG), a method in which a model draws on retrieved material to form its reply, to keep the interaction appropriate and educational and to steer it back to learning objectives. Claude also powers soft-skill discussions on learning mindset, on treating mistakes as a normal part of learning, and on goal-setting. Strict safety guardrails designed specifically to protect young users are incorporated throughout these interactions.

**Claude's part in Tari.** Almost everything in Tari is powered by Claude, which handles 95% of its interactions. Tari starts conversations about lesson planning on its own initiative. It offers private help with subject knowledge, so teachers do not risk their professional standing. Conversations carry across multiple messages, and Tari checks in when a user doesn't respond.

**What they share.** Running on WhatsApp lets both tools reach people on basic smartphones with no downloads and no banking access required. Product Manager Owen Henkel gave the reasons: "WhatsApp is the main communication platform in Sub-Saharan Africa," and "Many phone users can't access app stores without credit cards or formal banking."